**Offboarding question: after I deprovision someone in our identity provider, is there a second step to cut off their Claude artifacts?**

No second step is needed. On Claude Team and Enterprise plans, removing someone from your organization removes their access to artifacts at the same time, and that includes removal through your identity provider. Removing a person from a group while they stay in the organization works differently. In that case they lose access through that group shortly after the change syncs, and they keep it if the artifact was also shared with them directly or through another group.